**We're on Claude Platform on AWS and weighing Managed Agents against the Messages API. Is parallel tool use beta in either?**

It's beta in one of them. Parallel tool use, where Claude requests several tools in a single response, has the status Available in the Messages API and Beta in Managed Agents. Both cover all models.

The same split holds on three platforms: the Claude API, Claude Platform on AWS, and Claude Models on Google Cloud (Anthropic managed). One more difference may matter for your choice. The Messages API has the feature on by default and lets you switch it off with `disable_parallel_tool_use: true` inside `tool_choice`, while Managed Agents keeps it always on.